**Explainer: listing the traffic that still runs on pre-February 2026 models**

Suppose a Claude Console organization wants to know how much of its token usage comes from models older than Claude Opus 4.6 and Claude Sonnet 4.6. The data residency dimension of the legacy usage report offers a shortcut.

That dimension, `inference_geo`, exists on `/v1/organizations/usage_report/messages` so that an organization can track its data residency controls and check geographic routing. The usual query splits a week by geo and model: `starting_at=2026-02-01T00:00:00Z&ending_at=2026-02-08T00:00:00Z&group_by[]=inference_geo&group_by[]=model&bucket_width=1d`. The `group_by[]` parameter is repeated there, once per dimension.

Models released before February 2026 don't accept the `inference_geo` request parameter, so the report shows `"not_available"` for them. Because that string is also a valid filter value, it can select the older models:

```bash
curl "https://api.anthropic.com/v1/organizations/usage_report/messages?\
starting_at=2026-02-01T00:00:00Z&\
ending_at=2026-02-08T00:00:00Z&\
inference_geos[]=not_available&\
group_by[]=model&\
bucket_width=1d" \
  -H "anthropic-version: 2026-10-21" \
  -H "x-api-key: $ANTHROPIC_ADMIN_KEY"
```

The request does two things at once. The filter keeps the older models' usage, and the grouping reports it per model for each day. The same pattern with `inference_geos[]=us&group_by[]=model&bucket_width=1d` gives per-model daily usage for the `us` geo.

To learn who generates the traffic, change the grouping. Results can be grouped by API key, workspace, model, service tier, context window, data residency or speed.

This endpoint belongs to the legacy Usage and Cost API and needs Admin API credentials. It isn't available to Claude Enterprise organizations, and new integrations should use the Usage and Cost Analytics API (beta).